Run order can bias a timing comparison on the Claude API. Traffic load, time of day and the network all affect seconds, so a block of runs completed early and another completed later may differ for reasons unrelated to the setting being tested. When the setting is effort, which controls how many tokens a Claude model spends, the remedy on the eval is to alternate between levels as the test proceeds. This is called interleaving the levels in time.